**Limiting per-user token use in Claude Desktop on 3P**

To hold each user to a token allowance, an administrator sets two values: a window length in `inferenceTokenWindowHours` and a maximum of at least 1 for input and output tokens. Without the window length the maximum has no effect, and without the maximum usage is unlimited. The allowance is not a spending cap, because cached tokens are not counted, and someone with two devices may be counted separately on each. The maximum is the key `inferenceMaxTokensPerWindow`, supported from version 1.2581.0 and shown as "Max tokens per window".